**Q: Does the `ant` install script always grab the newest release? And do I need to uninstall before moving to a newer one?**

By default, the install script for the Anthropic CLI (`ant`) fetches the latest release, and upgrading is a matter of running the same command again. To choose a specific version, end the command with `sh -s X.Y.Z`, replacing `X.Y.Z` with the version number you want.

```sh
# Latest release; run again to upgrade
curl -fsSL https://platform.claude.com/install/ant.sh | sh

# Pinned version
curl -fsSL https://platform.claude.com/install/ant.sh | sh -s X.Y.Z
```

An unpinned command in a setup script installs whichever release is latest on the day it runs, so use the second form when the version matters. The script works on Linux, WSL and macOS without sudo.